**Q: Curious what Anthropic's lesson-planning skill considers the "hardest" version of a math problem. Any examples?**

The math reference of the `k12-lesson-plan-creation` skill, included with Claude for Teachers, defines the structurally hardest case as the one students most often get wrong, and it gives five examples. For K–2 story problems, it is start-unknown. For decimal multiplication, it is a product smaller than both factors. For the Pythagorean theorem, it is the missing-leg case. For rounding, it is a midpoint or a just-below-boundary number. For proportionality, it is a relationship that is linear but not proportional. The list is illustrative: Claude is expected to identify the hardest case for other standards as well, and to include it as a required problem or the exit ticket.